**One entry to strike from the betas list**

To let the model think after one tool result and before the next tool call, a Claude API workflow on extended thinking needed two things: a model that supports the behavior and a beta. Moving that workflow to adaptive thinking removes the beta requirement, because thinking between tool calls, known as interleaved thinking, is always possible in that mode. The migrated request should no longer list the beta, whose name is `interleaved-thinking-2025-05-14`.